A data engineer's nightly agent, written with the Python Claude Agent SDK, sometimes hits a command that errors out. She finds these cases the next morning by searching logs for the word "error", and she would prefer code that runs when a tool call goes wrong.

The `PostToolUseFailure` hook event is meant for handling tool use failures. A hook is a callback attached to a named event in the agent's session. Version 0.1.26 of the Python SDK added this event together with two types: `PostToolUseFailureHookInput` for the data the callback receives and `PostToolUseFailureHookSpecificOutput` for its event-specific output.

With version 0.1.26 or later installed, she writes a callback for `PostToolUseFailure`, types its input as `PostToolUseFailureHookInput`, and puts her alerting logic there in place of the morning log search.